An e-bike rental company has a tool that plans the overnight redistribution of bikes, which takes minutes. The developer looks for a special flag to mark the tool as slow and finds none.

With async tools on the Messages API, the custom tool keeps an ordinary definition. The request adds the wait tool, which Claude calls when it has nothing else to do or say until a result arrives. Async tools need no beta header of their own. In Python:

```python
import anthropic
from anthropic.types import ContentBlock, MessageParam, ToolResultBlockParam, ToolUnionParam

client = anthropic.Anthropic(max_retries=10)
tools: list[ToolUnionParam] = [
    {
        "name": "plan_rebalance",
        "description": "Plan bike redistribution for one district. A run takes minutes.",
        "input_schema": {"type": "object", "properties": {"district": {"type": "string"}}, "required": ["district"]},
    },
    {"type": "wait_20261101", "name": "wait", "max_wait_seconds": 600},
]
messages: list[MessageParam] = [{"role": "user", "content": "Plan tonight's moves for the harbor district."}]
response = client.messages.create(model="claude-opus-5-6", max_tokens=16000, tools=tools, messages=messages)
```

All four types come from `anthropic.types`; `ContentBlock` and `ToolResultBlockParam` annotate responses and results elsewhere in the loop. A call becomes async when its first `tool_result` has `status: "running"`.